`customize.toolbar.buttons` is the array in `client.init()` that adds custom toolbar buttons in Zoom Meeting SDK Web Component View. Every button has `text`, `className` and an `onClick` handler. The same `customize` object sets the active speaker indicator color through `strokeColor`, under a key that the partner-built Zoom plugin's skill spells `activeSpaker`.

```javascript
await client.init({
  zoomAppRoot: element,
  customize: {
    toolbar: {
      buttons: [
        {
          text: 'Custom Button',
          className: 'custom-btn',
          onClick: () => {
            console.log('Custom button clicked');
          }
        }
      ]
    },
    activeSpaker: {
      strokeColor: '#00FF00'
    }
  }
});
```